**Description and matter type of the legal inquiry in a request to Anthropic**

The description of the legal inquiry and the matter type of the legal inquiry are two separate items that Anthropic asks for in a law enforcement request for records. The description explains what the inquiry is about, and the matter type states what kind of matter it is. A law enforcement agent authorized to gather evidence in connection with an official investigation should provide both in the email sent to Anthropic.